Moderate Readiness is the middle band of the scoring guide in Anthropic's Enterprise AI Transformation Guide for Retail. It covers totals of 16-31 points on the guide's readiness matrix, which rates eight organizational dimensions from 1 to 6 each. Anthropic advises retailers in this band to begin with 2-3 strategic pilots in content generation or customer service while they modernize their data infrastructure.